**Anthropic git proxy: connected GitHub accounts**

The Anthropic git proxy serves git for a user's session on a Claude Code self-hosted runner by using the GitHub OAuth token stored for the session's creator. For that reason, each person who creates user sessions with a repository must connect their own GitHub account. Those sessions don't start for anyone who lacks that connection. If you operate a self-hosted environment (public beta on Team and Enterprise plans) with the proxy on, ask these people to connect GitHub.